`total_tool_calls` counts every `tool_use` block (a tool call from Claude) in a Python SDK check of parallel tool use on the Claude API. Dividing it by the number of messages that contain tool calls gives an average, which should be above 1.0 if parallel calls are working. The expression falls back to `0.0` when no message called a tool.

```python
messages = []  # Message objects returned by client.messages.create across your run

tool_call_messages = [
    msg for msg in messages if any(block.type == "tool_use" for block in msg.content)
]
total_tool_calls = sum(
    len([block for block in msg.content if block.type == "tool_use"])
    for msg in tool_call_messages
)
avg_tools_per_message = (
    total_tool_calls / len(tool_call_messages) if tool_call_messages else 0.0
)
```